Events that lack a log index during your very first verification of the beta Access Transparency log count as pre-log history. After that, an unindexed event appearing for the first time while you are enrolled breaks the rules, and so does an event whose index has vanished. Events you verified earlier must also return from the Activity Feed unchanged, at an identical index and with identical leaf bytes. A verifier enforces these conditions in the step that re-checks previously seen events.